**Q: Two prompts, both at `low` effort, and the hard one used noticeably more tokens than the easy one. Bug?**

That's expected. Claude treats the effort parameter as a behavioral signal, not as a strict token budget, so a level doesn't correspond to a set number of tokens. `low` is the most efficient level and saves significant tokens at some cost in capability, but it doesn't switch thinking off. Given a sufficiently difficult problem, Claude still thinks at the lower levels; it simply thinks less than it would at a higher one. A hard ceiling comes from `max_tokens` instead: on Claude Fable 5.2, for example, it limits total output, counting thinking plus response text.